**When compaction's thinking rules can be ignored**

An application that never returns thinking blocks to Claude, or that retains nothing after its summary, has no interaction between compaction and preserved thinking to manage. The rules start to matter once thinking goes back to a preserved-thinking model like `claude-haiku-5-5` and some turns follow the beta compaction block (`compact-2026-09-04`), your own summary, or a cut in the history. A user message that came in while the Claude API summarized in the background counts, and so does a recent exchange you held back from the compaction request. Such turns are named kept turns.